Knowing what to build and sticking with it is the founder's edge once anyone can build, in Anthropic's framing. Around that idea the company lined up founders and technical leaders from startups built on Claude to cover their judgement calls, their bets, and the path from a prototype to first revenue. These sessions made up the Founder stage at Code with Claude: Extended San Francisco on May 7, 2026.